The Community and Verified labels on MCP connectors in the Claude directory are a quality signal that users see. Community is the default label after Anthropic's automatic policy scan, and Verified follows a slower review with a functional test of each tool. A connector's tools run the same way under either label. One difference lies outside tool execution: for a directory connector, an MCP App's embedded websites and entry points are available only under a Verified listing.